**`printenv GITHUB_TOKEN` and `curl` as a gateway test**

This pair of commands checks the egress gateway of self-hosted Claude Managed Agents. An agent runs them in a session created with the credential's vault, here for a credential named `GITHUB_TOKEN` that lists `api.github.com`:

```bash
printenv GITHUB_TOKEN
curl -sS -H "Authorization: Bearer $GITHUB_TOKEN" https://api.github.com/user
```

`printenv` shows a placeholder beginning with `cma_ph_`. `curl` returns the profile of the token's GitHub account, since the gateway exchanged the placeholder for the token.